# How to Build and Review a Screen Under the frontend-design Skill

These steps arrange several instructions from the frontend-design skill, in Anthropic's claude-plugins-official repository, into a working order. The skill addresses them to Claude when it builds an interface.

1. **Settle the message before writing copy.** Ask what the design needs to say. Then ask how it can best be said so that the person can navigate the experience.

2. **Label controls by their effect.** Active voice is the default. A CTA (call to action, such as a button) should say exactly what happens when someone uses it, which is why the skill prefers "Save changes" to "Submit."

3. **Meet the quality floor.** The floor is a baseline with five parts: the design is responsive down to mobile, keyboard focus is visible, reduced motion is respected, the design is visually accessible, and the color palettes are harmonious. The skill says to build to this floor "without announcing it."

4. **Critique during the build.** Self-review happens as the work proceeds. Where the environment supports screenshots, take them and review them, since the skill reckons that "a picture is worth 1000 tokens."

5. **Record what was tried.** If there is a space for quick notes, write down the approaches already attempted. The skill says this can help in future passes, and it draws the parallel with human creatives, who have memory and always try to do something new.

Steps 4 and 5 each carry a condition: screenshots depend on support from the environment, and notes depend on having somewhere to keep them.